A freelance web developer typed `/fast on` in Claude Code's agent view, then kept checking the header to see whether her new sessions would use fast mode. The header was the wrong place to look.

Order comes first. In the dispatch input of agent view (`claude agents`, research preview), she should use `/model` to select a model that supports fast mode, and then enter `/fast on`. Entering `/fast off` switches it off again. The `/fast` command requires Claude Code v2.1.299 or later.

Turning it on isn't a guarantee: a session she dispatches begins in fast mode only when fast mode is available to her. The reliable indicator is the hint shown beneath the dispatch input, which tells her whether new sessions get fast mode. The setting stays with that window and isn't stored in a settings file.